**Worked example: a small-business owner sets up legal-builder-hub**

Consider an owner of a small business in Scotland who has no lawyer and wants community legal skills for her own use. She runs `/legal-builder-hub:cold-start-interview`, the setup skill of the `legal-builder-hub` plugin in anthropics/claude-for-legal.

The skill asks who will use the plugin day to day. The choices are lawyer or legal professional, non-lawyer with attorney access, and non-lawyer without regular attorney access. She picks the third.

That choice triggers a referral note. The skill tells Claude to name the professional regulator's referral service as the fastest way to find a lawyer. For Scotland that is the Law Society, which the skill also names for NI, Ireland, Canada and Australia; in the US it is the state bar, and in England & Wales the SRA/Bar Standards Board. Small businesses are also pointed to local law school clinics and SCORE mentors, and individuals to legal aid organizations.

Her role is saved under `## Who's using this` in the plugin config, next to `## Available integrations`. Plugins she installs later read it there, so skills with a non-lawyer mode do not ask her again.

Later the skill asks for her deployment context, meaning how she will use installed skills: Personal, Firm-internal or Product-embedding. She answers Personal, and the profile's `## Sources I trust` section gets the line `Deployment context: personal`. The answer seeds the `licenses:` list in `allowlist.yaml` with `MIT`, `Apache-2.0`, `BSD-2-Clause`, `BSD-3-Clause`, `ISC` and `CC0-1.0`. A skill under `MPL-2.0` would be refused by `/legal-builder-hub:skill-installer`, since that license is seeded only for Firm-internal use.